**Relaying an agent's status into team chat**

A mobile studio runs a Claude Opus 5.6 agent that fixes failing builds overnight, and a small bot posts its progress to the team channel. The bot currently forwards only `text` blocks, which carry the plan and most short updates. Updates longer than a sentence or two arrive as progress-update `thinking` blocks, which are empty by default, so they never get posted.

Displaying both kinds takes two steps. First, send this parameter with the `thinking-display-updates-2026-08-18` beta:

```text
thinking: {"type": "adaptive", "display": "updates"}
```

Each progress-update block then contains a summary of its update, while the model's reasoning stays hidden.

Second, change the bot's filter so that it posts the `text` blocks and every `thinking` block that has text, skipping the empty ones. The display setting is a beta feature, so the request must include that beta.